`agent.thread_context_compacted` is an event on the Amazon Bedrock session stream of Claude Managed Agents (beta). It indicates that context compaction, meaning summarization, occurred during the session. The object, `BetaManagedAgentsAgentThreadContextCompactedEvent`, has a `type`, an `id`, and a `processed_at` date-time that records when the compaction was processed.